**Q: What kind of tasks is Claude Code's `/goal` actually good for?**

Use it for substantial work whose end state can be verified. `/goal` keeps Claude working until a condition you set holds, so the task needs a finish line that can be checked. Good fits include:

* Moving a module to a new API, finished when every call site compiles and the tests pass
* Building what a design doc describes, finished when all its acceptance criteria hold
* Breaking a large file into focused modules, finished when each one is under a size budget
* Clearing a labeled issue backlog, finished when the queue is empty

Each example pairs a sizable job with an "until" clause that can be confirmed.